**Q: I'm new to Anthropic's earnings-reviewer plugin. When the morning-note skill runs, what sequence does it go through?**

In anthropics/financial-services, the morning-note skill lays out a four-step workflow. Step 1, Overnight Developments, scans for relevant events across the analyst's coverage universe. Step 2, Morning Note Format, supplies the template for the note, which should be readable in 2 minutes. Step 3, Quick Takes on Earnings, adds a fast reaction if a coverage company has reported. Step 4, Output, sets the delivery format: Markdown text for email or Slack, or a Word document if formal distribution is needed, held to 1 page at most.